An export sales rep at a stamping plant receives a request priced in a different currency from the plant's cost data. The metal price has been swinging, the closest prior job is old, and the delivery date looks impossible.

Claude for Manufacturing's quote-build skill gives Claude an instruction for each problem. Currency or unit mismatches between the RFQ (request for quote) and the cost data are surfaced, not converted silently. A volatile material price is cited as of its date, and the quote gets a validity caveat. Stale cost history is cited as of the date each work order closed, because a comparable priced in a different material market is still useful only if its age is visible. A date the shop cannot hit is never quietly quoted; Claude says so and gives the earliest date that can be met.